A 500% increase in revenue is the headline number in a Claude customer case study about a small European software company. Two other figures accompany it: monthly customer churn fell by 20-30%, and sign-ups from new customers grew by 300%. The case study reports all three as outcomes that followed the integration of Claude into tl;dv, a platform that specializes in meeting intelligence.